During testing, an engineering manager opens a fresh coding session in the company's new Claude desktop build and notices it started in an automatic permission mode that nobody on the team chose. His team had agreed not to offer that mode to developers.

This is the default in Claude Desktop on 3P, the deployment where Claude Desktop sends inference through a third-party provider. New Code sessions normally start in Auto mode, one of the app's permission modes, and Code keeps offering it unless an admin sets `autoModeEnabled` to `false`.

To remove it, the admin sets `autoModeEnabled` to `false` before the first user signs in. The value should come from the Enterprise Admin Console, an MDM profile, or a bootstrap server, because users can edit the local configuration file. A check on a test device then shows whether users can still change it.